**You may not need to add a declared marketplace**

Marketplaces declared in settings get registered by Claude Code without a manual add. So when an attempt to add one is refused with `its source doesn't match its extraKnownMarketplaces entry in user or managed settings`, the plugin catalog you want may already be in place. Check before trying again: a name that appears among the registered marketplaces needs no further add. The in-session command for that check is `/plugin marketplace list`.